**Q: One of our teams is still on Claude Code v2.1.332. Which alias changes came with that release for Foundry, Agent Platform and Mantle?**

In v2.1.332, the `sonnet` alias changed to resolve to Sonnet 5.5 on Google Cloud's Agent Platform and on Microsoft Foundry. On Mantle alone, it changed to Sonnet 5. Microsoft Foundry saw two more changes in that release: `opus` resolved to Opus 5.5, and `default` resolved to Sonnet 5.5. Note the pairing on Foundry, where the default in that version was the Sonnet model rather than Opus. Later releases changed these aliases again, so these values describe v2.1.332.